# Credentials in Claude Tag bundles

Claude Tag organizes the things Claude needs into bundles, and a bundle can be attached to a Slack channel. Organizations on a Claude Enterprise plan can manage bundles from their own systems through the Claude Tag API, which is in beta. Such a system can create a bundle, fill it with credentials and with allowed or blocked domains, and attach it to a channel. An approval workflow might use this to hand a team's channel its tools, and a secrets manager might use it to rotate a credential.

A credential is the part of a bundle that lets Claude call an authenticated service. Claude does not see the secret. Instead, Agent Proxy adds the credential to Claude's requests that go to the hosts listed for it in `allowed_hosts`.

The API withholds the secret too. When a credential is added, the response contains the credential's `id` but never the secret value. The calling system should record that `id`, since changing the credential later requires it.

Hiding a secret does not restrict its use. Every person who can work with Claude in a place where the bundle applies can have Claude make calls with the credential. The secret should therefore carry only the access that Claude needs.

A credential can also be narrowed by path. Sending `path_prefixes` when adding it limits the credential to certain paths on its allowed hosts. For a billing service at `billing.example.com`, a `path_prefixes` value of `["/v1/invoices/"]` confines the credential to the invoice paths.